At a community center, the volunteer who looks after the computers gets a request from the events team, who want to add a lettering tool to Claude for their posters. He likes to know what an add-on contains and which outside address it connects to before he agrees.

The tool is Bubble Letter Generator, a plugin in the Claude marketplace, and its listing answers him under the heading "What's included". Two items appear there. The first is "Pagespool for FontForge", which connects to api.pagespool.com. The second is a component named bubble-letter-generator, described as being for use when someone wants text in bubble, balloon, puffy or graffiti letters.

He can write down both names for the events team and note api.pagespool.com as the address that the listing gives for Pagespool for FontForge.